Work begun in a browser can be resumed later in another place when the session belongs to an account instead of to one device. Anthropic gives this as the reason why a task started in the Claude in Chrome side panel is portable: as of August 12, 2026, the extension's panel runs a Claude Cowork session, and Claude Cowork sessions are held with the user's account.